**We have a mixed fleet, some Windows machines and some Macs, and the credential helper lives at a different path on each. Do I really need to maintain two Claude Desktop configurations?**

One configuration is enough. Claude Desktop v2.2553.0 (2026-09-17) added `inferenceCredentialHelperWindows` for third-party (3P) deployments. Its value is the absolute path of the credential helper executable on Windows devices, and on those devices it is used instead of `inferenceCredentialHelper`. Put the Windows path in `inferenceCredentialHelperWindows` and the macOS or Linux path in `inferenceCredentialHelper`, and the same configuration can serve Windows devices alongside macOS or Linux ones.